**Deciding a spend limit increase request**

A request to raise a spend limit is decided by a POST that ends in either `/deny` or `/approve`, appended to /v1/organizations/spend_limit_increase_requests/{spend_limit_increase_request_id}. Denying yields a `SpendLimitIncreaseRequest`, whereas approving yields an `IncreaseRequestApproveResponse`, so code that handles both outcomes receives two types. In the Anthropic Python SDK, both actions take the request ID first and then keyword parameters: `deny(spend_limit_increase_request_id, **params)` and `approve(spend_limit_increase_request_id, **params)` on `client.organization.spend_limits.increase_requests`.

```python
# SpendLimitIncreaseRequest
denied = client.organization.spend_limits.increase_requests.deny(
    spend_limit_increase_request_id, **params
)
```